Five items is the preferred size for the list of emails a small business owner must personally deal with. Eight genuine items should all be shown, while twenty is read as a sign that the threshold is wrong, and the fix is tighter triage instead of a longer list for the owner. These numbers govern the "Needs you" bucket in the triage rules that Anthropic's Small Business plugin gives its inbox-manager skill.